**Q: Our self-hosted Agent Proxy logs heartbeats refused with status 400, and a message naming the agent proxy says "Required update to continue:". Should I update the Claude Code runners first, since there are more of them?**

Start with the proxy. A heartbeat refused with status 400 is fixed by updating the Agent Proxy, which you do by updating its Claude Code; the proxy changes version only when it restarts. For `Required update to continue:` in a message that names the agent proxy, runners behind a running proxy need the same order: update every copy of the proxy, then the runners. Other runners follow their update steps instead. Replacing a running runner interrupts its sessions. If your secrets file has an `identity:` entry, limit its cloud access before updating.